A subtitle-drafting startup sells to film festivals and wants each festival to cover its own Claude costs. Until now every call has come from the startup's servers, but one large festival asks to run the tool in a deployment of its own, which the startup can't fully control.

Linked billing on Claude Platform offers two ways to charge a customer, and the choice depends on who runs the calling code. When your own back end sends every request that bills a customer, bill them as your operator service account; per-customer credentials aren't needed. When code you don't fully control calls Claude for one customer, as in a single-tenant deployment or an agent's sandbox, hand it that customer's OAuth access token. The large festival's deployment gets its own token, which can bill only that festival. Claude Platform OAuth is a Beta Service and can change.